`/service_dependencies` is the PagerDuty API path prefix for reading what dependencies a service has. The endpoint reference of the pagerduty-api skill in Anthropic's claude-tag-plugins repository lists two GET endpoints under it, one for a business service and one for a technical service, each taking the service's `{id}`.

```
GET /service_dependencies/business_services/{id}
GET /service_dependencies/technical_services/{id}
```